`inferenceFoundryResource` is the Claude Desktop on 3P (third-party) managed-configuration key that the app labels "Azure AI Foundry resource name". Another Azure AI Foundry connection key is `inferenceFoundryBaseUrl`, labeled "Azure AI Foundry base URL". Both are in the Connection category, and both also work with the Admin Console, a kind of deployment additional to the default routes of MDM profile, local configuration file and bootstrap server.